**Two drafts for my Claude API news tool's description: "Searches the news index" versus a longer one that spells out when to use it. Does the longer one earn its extra words?**

Take the longer draft. Claude reads a tool's `description` to decide when to use that tool, so the text should be prescriptive about the moment to call it as well as about the function. A trigger condition is a sentence such as "Call this when the user asks about current prices or recent events":

```json
"description": "Searches the news index. Call this when the user asks about current prices or recent events."
```

The payoff is documented for recent Claude Opus models, which reach for tools more conservatively. On those models, trigger conditions give a measurable lift in should-call rate, meaning how often Claude calls the tool when it ought to.